Cowork usage tags, which are in beta, are labels that people fill in on their Cowork projects in Claude Desktop. They let admins break down usage by tag, and Anthropic gives client as an example of such a tag. The feature is for organizations that run Claude Desktop on a third-party cloud. The work is split between two groups: the people with Cowork projects enter the tag values, and admins use those values to divide up usage.